**Sorting the Claude Platform Skills API by HTTP method**

Eight operations make up the Skills API, and three HTTP methods cover all of them. The split is two, four and two: `POST` handles two operations, `GET` handles four, and `DELETE` handles two.

The numbers are even because the API has two tiers of resources and each method appears on both. The upper tier holds skills, at `/v1/skills` and `/v1/skills/{id}`. The lower tier holds versions, which sit under the skill that owns them, at `/v1/skills/{id}/versions` and `/v1/skills/{id}/versions/{version}`. In these paths, `{id}` stands for a skill ID and `{version}` stands for one version of that skill.

**`POST` creates.** Create Skill and Create Version are the two operations that use it, one on each tier.

**`GET` reads.** Each tier has one operation that lists and one that fetches a single item:

| Tier | Lists | Fetches one |
|---|---|---|
| Skills | List Skills, `/v1/skills` | Get Skill, `/v1/skills/{id}` |
| Versions | List Versions, `/v1/skills/{id}/versions` | Get Version, `/v1/skills/{id}/versions/{version}` |

**`DELETE` removes.** `DELETE /v1/skills/{id}` is aimed at a skill. `DELETE /v1/skills/{id}/versions/{version}` is aimed at a single version of a skill. The method is identical in both, so the path alone decides whether the target is the skill or one of its versions.

To classify any Skills API request, read the method to learn the action, then check whether the path contains `/versions` to learn the tier.